**Q: I assumed the screen share area in the Zoom plugin's React call example is always mounted and just sits empty when nobody shares. Is that how it works?**

No. The Zoom plugin's complete `@zoom/videosdk-react` example renders `ScreenShareContainerComponent` only when `screenshareUsers.length > 0`, meaning at least one user is sharing. Inside it, each `userId` maps to a `ScreenSharePlayerComponent`. The local preview is a separate piece: `LocalScreenShareComponent` receives the `ScreenshareRef` from the `useScreenshare()` hook and sits outside that condition. Sharing starts with `startScreenshare({ audio: true })`, which comes from the same hook.

```tsx
const screenshareUsers = useScreenShareUsers();
const { ScreenshareRef, startScreenshare } = useScreenshare();

{screenshareUsers.length > 0 && (
  <ScreenShareContainerComponent className="screenshare-view">
    {screenshareUsers.map(userId => (
      <ScreenSharePlayerComponent key={userId} userId={userId} />
    ))}
  </ScreenShareContainerComponent>
)}

<LocalScreenShareComponent ref={ScreenshareRef} />

<button onClick={() => startScreenshare({ audio: true })}>
  🖥️ Share Screen
</button>
```